**What to check before repointing a production app at your own server**

Swapping the base URL and the API key gets requests to a self-hosted Claude Managed Agents server, but it doesn't guarantee that each feature behaves as it did on the hosted service. An MCP server's host has to be on an allowlist, prebuilt skills have to give way to uploaded custom skills, and webhooks never arrive. Anthropic's guide "Differences from the hosted service" covers further features, so compare your application against it ahead of the migration.